`tool_choice: {type: "auto"}` combined with a prompt instruction replaces forced tool use on Claude Fable 5.2 and 5.1, Claude Mythos 5.2 and 5.1, Claude Opus 5.6 and 5.5, and Claude Sonnet 5.6 and 5.5. These models answer `{type: "any"}` and `{type: "tool", name: ...}` with 400 `tool_choice: type "tool" and "any" are not supported for this model.`, on `count_tokens` and Batches too. Add `strict: true` when tool arguments must be valid against the schema. Structured outputs are the other option.

```json
{"tool_choice": {"type": "auto"}}
```